**Q: Some people who find our MCP connector in Claude won't have an account with our product yet. Is there a way for them to create one in the middle of connecting, or do they have to go register on our site first?**

There is a way. As the connector's author, you can add Claude as a sign-in option for your product. With that in place, people can sign up for your product using their Claude account while they connect the connector, so someone new to your service can register as part of connecting.